Attackers can map an organization's systems with automated reconnaissance, so the defender's own list needs to match or beat that accuracy. It should stay current, cover all hosts, services and API endpoints facing the internet, and feed into penetration tests and red-teaming. Two ideas justify the effort: unknown systems cannot be defended, and a smaller exposed surface gives less to attack. Anthropic groups this advice under "Reduce and inventory what you expose" in the guidance "Preparing your security program for AI-accelerated offense."